**External key configs and what an update can change**

The Claude API represents a CMEK (customer-managed encryption key) configuration as an `ExternalKey` object. Each config belongs to the caller's organization and is scoped to that organization, and workspaces attach to it. Among other things, a config carries a human-friendly `display_name`, a data residency `geo`, and a `provider_config` that identifies the KMS (key management service) provider.

An existing config is edited through the Update External Key endpoint:

```
POST /v1/organizations/external_keys/{external_key_id}
```

The update is partial. A request body needs only the fields that should change, and every field left out keeps its current value.

How much may change depends on the field and on the state of the config. `display_name` can be edited at any time. `geo` and `provider_config` lock as soon as any workspace references the config. The provider fields become effectively immutable at that point because data that is already encrypted needs the config in order to be decrypted.

Google Cloud keys carry a stricter rule. Their provider and their `key_name` can never be changed, and this holds even when no workspace references the config yet.

| Field | No workspace references the config | A workspace references the config |
|---|---|---|
| `display_name` | Editable | Editable |
| `geo` | Not locked | Locked |
| `provider_config` | Not locked, apart from the Google Cloud exception | Locked |
| Provider and `key_name` of a Google Cloud key | Locked | Locked |